Agents that flag risks and surface insights continuously, without waiting for someone to type a slash command or for a scheduled report to run, were the stated next step for one Claude Code customer's revenue team. That customer is OpusClip, the AI video clipping platform, whose ten-person B2B revenue team had used Claude Code to build call intelligence, renewal automation, and customer dashboards. The company framed the change as a move from on-demand workflows to proactive ones.